A freight forwarder wants Claude to read PDF packing lists, merge them, and occasionally complete a form. Its developer needs a layout that doesn't load all this guidance every time.

An Agent Skill fits: Claude reads its `SKILL.md` when the Skill becomes relevant and other files only as needed. Anthropic's "high-level guide with references" pattern is demonstrated with PDFs. The frontmatter states what the Skill does and when to use it, and the body holds a short quick start plus links:

````markdown
---
name: pdf-processing
description: Extracts text and tables from PDF files, fills forms, and merges documents. Use when working with PDF files or when the user mentions PDFs, forms, or document extraction.
---

# PDF Processing

## Quick start

Extract text with pdfplumber:
```python
import pdfplumber
with pdfplumber.open("file.pdf") as pdf:
    text = pdf.pages[0].extract_text()
```

## Advanced features

**Form filling**: See [FORMS.md](FORMS.md) for complete guide
**API reference**: See [REFERENCE.md](REFERENCE.md) for all methods
**Examples**: See [EXAMPLES.md](EXAMPLES.md) for common patterns
````

Claude loads `FORMS.md`, `REFERENCE.md` or `EXAMPLES.md` only when needed.